**Is there a toggle that flips an existing Foundry deployment of Claude Sonnet 5.6 from Hosted on Anthropic to Hosted on Azure?**

The documented route for Claude in Microsoft Foundry is a replacement deployment. The two hosting options are Hosted on Azure (inference runs on Azure infrastructure) and Hosted on Anthropic (inference runs on Anthropic infrastructure), and Claude Sonnet 5.6 is offered in both. The steps are the same in either direction:

1. Deploy the model's other hosting version, either inside your current Foundry resource or in a fresh one.
2. Change your application so the `model` parameter carries the new deployment's name.
3. After traffic has shifted over, delete the original deployment.

If you picked a fresh resource in step 1, also repoint the application's endpoint and credentials.